Analysts at an investment firm keep clicking one button in Excel that approves every future call to their market-data tools. Priya, an Owner of the organization, wants to hide it so they approve each call separately.

The button is "Always allow", for example "Always allow FactSet tools", on a connector's approval card in the Claude for Microsoft 365 add-in. The add-in asks before each tool call unless a member selects it, and the choice covers all of that server's tools. No Enterprise Admin Console setting removes the button.

What Priya can control is whether members get the MCP server behind the connector. To keep its tools from members, she withholds it, either by removing it in the console for everyone or by setting a server list without it in a group's permission policy. Either way, it is withheld from Claude Desktop too.